**A teammate told me that turning on Azure logging for our Claude deployment in Microsoft Foundry opens up our content to Microsoft and Anthropic. Is that right?**

That is a misunderstanding of how the logging works. Azure's logging services for Claude in Microsoft Foundry are configured within your own Azure subscription. Enabling them does not provide Microsoft or Anthropic with access to your content beyond what is necessary for billing and service operation. Anthropic in fact recommends logging your activity on at least a 30-day rolling basis, so you can study usage patterns and investigate problems with tools such as Azure Log Analytics.